A plant running Claude for Manufacturing without a CMMS (maintenance system) connector sees the effect in more than one place: `breakdown-diagnosis` is affected, and so is the maintenance-work-orders-in-progress line in `daily-production-report`, among others. One missing item can limit several skills, and Claude is told to list all of those that appear in the degradation map of `reference/config-profile.md`, not just the hardest hit. This requirement applies to the gaps list that the `onboarding` skill produces.